The deal preparation artifact is the document Claude produces when a salesperson asks for help getting ready for a deal. To build it, Claude searches the connected CRM for comparable deals and identifies patterns that separate wins from losses. The artifact then gathers the key insights and data points in a form the rep can scan before a call. In one example, Claude located 9 comparable healthcare deals from the previous 18 months, of which 6 were won and 3 lost.